**Q: Even the strictest setup checks an agent's authorization once when its session begins, right?**

No. In Anthropic's guide "Zero Trust for AI agents", the Advanced-tier permission model is continuous authorization with real-time policy evaluation, which evaluates authorization at each action instead of at session start. Threat intelligence and behavioral analytics are integrated into those decisions, and access is revoked immediately when risk indicators change. As a result, a compromised agent can have its credentials revoked the moment it fails a challenge. The guide presents Advanced as aspirational for most organizations and as the baseline for those with high-risk deployments or stringent regulatory requirements.